**With a customer-held bucket for Enterprise Frontier Safeguards, can anyone in Anthropic's AWS account assume the IAM roles created in ours? The trust policy lists their account root.**

No, conditions narrow that principal. Claude Platform's Enterprise Frontier Safeguards (EFS) Terraform setup file creates five retained-data roles named `anthropic-efs-<role_digest>-<role>`: ingest, read, maintenance, media-erasure and verify. The digest is 20 characters made from your ids and bucket name.

`sts:AssumeRole` is allowed only when the caller's ARN matches Anthropic's `anthropic-storage-broker-*` roles, `aws:PrincipalOrgID` is Anthropic's AWS organization, `sts:ExternalId` matches your setup's external ID, and `sts:SourceIdentity` is one of the values allowed for that role, such as `anthropic-efs-ingest` for ingest. A second statement lets those same callers use `sts:SetSourceIdentity` with those same values.